**Q: How do emailed sign-in links show up in compliance logs?**

They appear as magic link activities, a magic link being a sign-in link sent by email. The Claude Compliance API endpoint `GET /v1/compliance/activities` uses three types:

- `magic_link_login_initiated`: a user requested a magic link sign-in email.
- `magic_link_login_succeeded`: a user successfully signed in with a magic link email.
- `magic_link_login_failed`: a magic link sign-in attempt failed.

An initiated activity means only that the email was requested, so look for the succeeded type to confirm an actual sign-in. All three can be requested together with the `activity_types[]` filter:

```
GET /v1/compliance/activities?activity_types[]=magic_link_login_initiated&activity_types[]=magic_link_login_succeeded&activity_types[]=magic_link_login_failed
```